A platform engineer named Devraj writes a nightly job for his Claude Enterprise organization. The job compares the list of installed extensions against his deployment manifest and wipes anything it doesn't recognize. On the first dry run it flags several entries, one of them made by an analyst who left the company months ago.

The Plugins API's Delete Plugin endpoint, `DELETE /v1/organizations/plugins/{plugin_id}`, is able to remove all of these. It works on Plugins that belong to the organization and on Plugins that belong to a member, including a member who has since left. That reach is the reason to change the job's rule. A Plugin should not be deleted only because the pipeline did not create it, since a member or an administrator might have added it in claude.ai. Deletion is permanent and takes every version, so Devraj needs a better criterion than "absent from my manifest."